The Primary Owner is a role designated by a university's organization in Claude for Education, Anthropic's commercial product for university partnerships. This person manages each user's Claude for Education account together with all of the data associated with it. A user whose account comes from the university's partnership therefore has an account under the management of the designated Primary Owner.